Months ago, Fatima pushed an AWS profile to the data team's computers through Claude Code's managed settings. Now the company's token script runs everywhere except on those machines, even though its location and permissions match the others.

The older setting is the cause. For organizations that manage Claude Code in the terminal from the Enterprise Admin Console, the **Helper script** on the **Connection** page doesn't run on a computer whose Claude Code managed settings set a credential for the organization's cloud provider, such as `AWS_PROFILE`. This condition is separate from the checks Claude Code makes on the script's files and folders, so passing those checks doesn't override it.

For the **Helper script** to run on the data team's computers, their managed settings can't set that cloud provider credential.